**Questions and answers: interruptions, gaps and skipped steps in a Claude Code Migration Kit run**

The answers below describe `templates/RULEBOOK.md`, the translation rulebook template in Anthropic's repository anthropics/code-migration-kit-with-claude-code, a starter kit for large-scale language migrations with Claude Code.

*What allows a migration run to be resumed?*

Output files on disk are how done-ness is detected. For that reason, the template's section 4 treats its naming and output path rules as the thing that makes the entire run resumable, and it says explicitly that they are not style preferences.

*What happens when an implementer reaches a site that has no row in the inventory?*

The inventory is `migration/inventory.tsv`, the file where gap decisions are looked up. The template classes a missing site as a bug in the inventory and gives three instructions: flag it, apply the UNKNOWN rule, and keep moving. The UNKNOWN rule means choosing the most conservative representation the target language offers and attaching a `TODO(port):` marker that states the open question. In the template's words, "UNKNOWN is an answer; a stalled batch is not."

*Where is it recorded when the run departs from the documented process?*

Section 7 holds a deviation log, and every departure receives one line there. Skipped passes, waived checks and untriggered defaults all belong in it.

*What does a log line contain?*

It has four parts, matching the table columns ID, Date, Deviation and Sanctioned by. The ID follows the `DEV-001` style, the date comes next, then a statement of what was skipped or waived, and finally who sanctioned it.